First-pass errors down 97%, cost down 27%, and latency down 34% are the figures one company reported for its task-based long-running agents. Those agents draw lessons from each session so that past mistakes are not repeated, and their memory is workspace-scoped and observable. The company is Rakuten, which obtained these results using memory in Claude Managed Agents.